**Reference files in place of long design prompts**

Reference files, meaning brand styling documents and screenshots of designs, let a user show Claude a look instead of describing it at length. After uploading them, the user says "match this visual approach". Claude interprets the typography style, color relationships, spacing rhythm and overall mood. Visual examples capture subtle qualities that are difficult to articulate in text.